What goes into an automated email drafter so that the facts are right and the writing still sounds like the sender? A sales enablement manager at a cybersecurity vendor is asking this before building one. John Albert's August 7, 2026 article says the inbox skill that Anthropic's business development team runs in Claude has three parts. The first is a thin system prompt. The second is the team's sales knowledge base, a document of common inbox questions and best answers, which serves as context and as the source for product facts. The third is a profile of the rep's writing style. Every rep creates that voice profile with a separate voice skill, which reads through documents, messages, and emails the rep has written.